**Three wording choices in a postmortem prompt**

"Reconstruct," "root cause and contributing factors," and "be blameless" are three phrases worth including when prompting Claude Cowork for a postmortem. Asking for a reconstructed, timestamped sequence instead of a summary builds the timeline from evidence, not memory. Keeping root cause apart from contributing factors forces a real causal chain instead of one scapegoat line. Stating the blameless tone keeps the language on system behavior, so the document survives review.